**A teammate created our Voyage AI key in Atlas and says it's scoped to a geography. Can I still follow examples that use `ai.mongodb.com`?**

Change the endpoint first. Model API keys from MongoDB Atlas work with the host `ai.mongodb.com`, with one exception: a key scoped to a geography uses that geography's endpoint. Your key falls under the exception, so a URL such as `https://ai.mongodb.com/v1/embeddings` should be replaced with the endpoint for the geography that the key is scoped to.

For an Atlas key with no geographic scope, `ai.mongodb.com` is the right host for the Atlas Embedding and Reranking API. Keys issued by the Voyage AI platform rather than Atlas are a separate case, and MongoDB covers them with a migration guide.